`defaultModel` is a configuration key in Claude Desktop on third-party (3P), version 20.24353.0 or later, that names the model new sessions start on. An administrator sets it to a model ID and leaves the `inferenceModels` list unset:

```json
{
  "defaultModel": "claude-sonnet-5"
}
```

With no fixed list in place, the model picker continues to offer every model found by model discovery, the process that fills the picker from the provider's model list. Earlier versions of the app don't recognize `defaultModel`, so devices should be updated before the key is deployed.